A bookkeeper who runs her own practice dreads phoning a long-time client and pitching them as though they had never met. Her contacts mix prospects, clients and a few entries with no stage filled in.

The lead-triage skill in Anthropic's Small Business plugin uses each contact's lifecycle stage, the `lifecyclestage` field, to prevent this. Calling a `Customer` or `Evangelist` as a lead prospect is embarrassing, so the skill tells Claude to filter strictly to Lead or MQL. Contacts with a blank stage are not dropped; they stay on the list with a warning attached:

```
Filter strictly: lifecyclestage = Lead or MQL only.
If a contact has a blank lifecycle stage, include with a warning flag:
"⚠ Lifecycle stage not set — confirm this is a lead before calling."
```

She checks any flagged contact before she dials.